**Where a time bucket stops**

With `bucket_width=1d`, a row of the legacy Claude Enterprise per-user cost report that starts at `2026-09-01T00:00:00Z` runs up to, but not including, `2026-09-02T00:00:00Z`. The closing boundary is always one bucket width after the row's `starting_at`, given in UTC and RFC 3339 format. Requests to `/v1/organizations/analytics/user_cost_report` that omit `bucket_width` get null there. The row field reporting this exclusive boundary is `ending_at`.